Whether a Claude Managed Agents agent carries on with its work and answers messages while tool calls are still running depends on the session's async tools setting. Its two defined forms are `BetaManagedAgentsSessionAsyncToolsEnabled` and `BetaManagedAgentsSessionAsyncToolsDisabled`. Client code has to cope with unknown variants as well, because the beta Sessions API declares `BetaManagedAgentsSessionAsyncTools` an open union.